Claude Code and Computer Use are two applications built by Anthropic, and each serves a double purpose. Both are useful tools in their own right: Claude Code assists with coding in the terminal, and Computer Use lets Claude interact with a desktop environment. Both are also real-world examples of AI agents in action. A developer who understands how they work gains a solid foundation for building agents later.